Consider a round that aims to bring a Claude-powered app's cost down while quality holds. The subagent proposing the change needs to know that cost is the target and lower is better, that the quality score must not regress, and what it is not allowed to modify. In eval hill-climbing these three items are the target metric with its direction, the guardrail metrics and the off-limits list, and all of them are written into the analyzer's prompt.